**One of my chats is completely dead but starting a new one works fine. What's going on, and where do I even see the real error?**

In Claude Desktop on third-party (3P), the setup where the app reaches models through your organization's LLM gateway, this is a known pattern: every message in a single conversation fails while new conversations work. On Claude Desktop 18.19841.1 or later, the error can end with this line:

`If other sessions work and this one keeps failing, start a new session.`

If you're working in Code, select **View details** on the error card to read the error's text. Pass that text to whoever runs the gateway, since the diagnosis happens in the gateway's logs.